**Q: What do people normally write the eval runner in for a Claude app?**

Usually a plain Python script. The runner is the part of an eval that executes your Claude app against each input example so that the outputs can be graded, and a simple script is the common way to do that job.

It isn't a requirement, though. A CLI works, a pytest suite works, and so does anything else that fits your project's stack. If your team already launches its internal tasks as command-line tools, the runner can be one more of them. The form of the runner matters much less than whether you recognize the inputs as the cases you care about and agree that the grades measure the right thing.